A freelance developer, Tomás, has promised a client a Claude Code plugin with a custom agent and wants a checklist that takes him from the idea to a finished file.

The AI-Assisted Agent Generation Template in Anthropic's plugin-dev plugin (repository anthropics/claude-plugins-official) lays the work out in four steps:

1. **Describe Your Agent Need.** Tomás decides on the task, the triggers, whether the agent is proactive or reactive, and its key responsibilities.
2. **Use the Generation Prompt.** He sends his description to Claude with the agent-creation-system-prompt loaded and asks for only a JSON object.
3. **Claude Returns JSON.** The configuration has the fields `identifier`, `whenToUse` and `systemPrompt`.
4. **Convert to Agent File.** He creates `agents/[identifier].md` from that JSON.

The first, second and fourth steps are his to do. Claude's part is producing the JSON in the third.